A brand strategist evaluating a writing tool for a client wants to read the thinking behind it and to see samples of copy before and after correction. She asks where to look.

The brand-voice-enforcement skill in Tribe AI's Brand Voice plugin for Claude Cowork, published in the anthropics/knowledge-work-plugins repository, lists two reference files:

```
references/voice-constant-tone-flexes.md
references/before-after-examples.md
```

The first covers the "voice constant, tone flexes" mental model, in which the brand's personality stays fixed while tone adapts by content type and audience. It also explains the structure of the "We Are / We Are Not" table and the tone-by-context matrix used to set formality, energy and technical depth. The second holds before/after content examples per content type, showing enforcement in practice. The strategist would open the first file for the reasoning and the second for the samples.